**I've been doing traffic breakdowns for years and always sort flows by size. Why does the claude-tag-oncall ingress/egress graph order them differently?**

Sorting by absolute size puts the biggest steady flow first every time, and the plugin's charts reference says that ordering "says nothing". The ingress/egress graph, which shows traffic in and out at a boundary, breaks the change down by source→destination pair and ranks the pairs by growth against a pre-spike baseline. The pair carrying the change therefore leads. Two forms are allowed for the breakdown: stacked areas over the window, or ranked bars for the spike window.